# Decision guide: which switch controls which 2.1.300 feature

Claude Code 2.1.300 (October 14, 2026) brought features with different starting states. Some waited for you to opt in, and others needed a setting to stop them.

| Goal | Where | Control |
|---|---|---|
| Use an advisor | Claude Platform on AWS | `/advisor`, `advisorModel` or `--advisor` |
| Turn the advisor off | Claude Platform on AWS | `CLAUDE_CODE_DISABLE_ADVISOR_TOOL=1` |
| Keep editor selections out of messages | VS Code | `claudeCode.attachSelection` |
| Send uncompressed requests | api.anthropic.com | `CLAUDE_CODE_GZIP_REQUEST_BODIES=0` |
| Let Claude answer in shared Slack channels | Claude Tag | An Owner or Claude Tag admin |

**Opt-in features.** The release added `/advisor` on Claude Platform on AWS, and no advisor ran until one was picked through the command, the setting or the flag. Support for Slack Connect channels, which are channels shared with another organization, was also off by default. An Owner or Claude Tag admin could let Claude in Slack answer there. Access bundles that an admin had already attached to a channel continued to apply once it became a Slack Connect channel, without being removed and attached again.

**Behavior you can stop.** Gzip compression began to apply to large requests to api.anthropic.com even when telemetry was disabled, so it needs its own variable. In VS Code, the new `claudeCode.attachSelection` setting was added to stop text selected in the editor from being added to your messages.